A release manager worries about a loop: if an AI writes a change and also judges whether the change is good, nothing independent stands between it and customers. She wants to see how a large firm breaks that loop.

JPMorganChase's approach appears in Anthropic's November 9, 2026 article on the firm's use of Claude Code. Thousands of automated tests and approval gates check every code change. An automated gate returns a hard pass or halt, and the pipeline, the automated path that carries code toward production, enforces that result. Because the verdict comes from the gate and the pipeline, Claude can't sign off on its own work. People at JPMorganChase stay accountable for every production change.